An adjunct who co-teaches an immigration clinic wonders what he has to say to get Claude to adjust the clinic's saved settings. He can't remember what the settings are called, only that a new term is starting.

He doesn't need the exact names. The customize skill in the legal-clinic plugin, part of Anthropic's anthropics/claude-for-legal repository, is meant for requests such as "change my [thing]", "new semester", "add a practice area", "update my config" or "customize". Its argument can be either a section name or a description of the change, as its hint shows:

```
argument-hint: "[section name, or describe what you want to change]"
```

So after `/legal-clinic:customize` he can name a section of the clinic profile, such as Semester, or describe in his own words what should be different.